**Q: New to this and on Windows. Guides say my own Claude Code skills go in `~/.claude/skills`, but what path is that on my machine?**

On Windows, the directory for personal skills is:

```
C:/Users/<your-user>/.claude/skills
```

Swap `<your-user>` for your Windows user name. This is the Windows form of `~/.claude/skills`, the skills directory in your home folder. A skill is a folder containing a `SKILL.md` file, with a name, a description and instructions for a task. Personal skills are the ones that stay with you across all of your projects, so a skill describing your preferred documentation format, saved at that path, is available to Claude Code whichever project you open.